A developer building a virtual choir rehearsal room wonders how many singers' faces one laptop can show at once before he lays out a grid. The Zoom Video SDK for Web offers two capability checks, described in the video-rendering guide of the Zoom plugin for Claude. `stream.getMaxRenderableVideos()` returns the number of videos the device can render, and `stream.isSupportMultipleVideos()` tells him whether rendering several videos is supported at all.

```javascript
const maxVideos = stream.getMaxRenderableVideos();
console.log('Can render up to', maxVideos, 'videos');

if (stream.isSupportMultipleVideos()) {
  // Can render multiple participant videos
} else {
  // Limited to fewer simultaneous videos
}
```

When the second check comes back false, the device is limited to fewer simultaneous videos. For that case the guide suggests considering active speaker mode.